**Q: How many organizations does a company offering EFS end up needing, assuming our own staff use Claude too?**

Plan on one organization for your customers' traffic and another for your internal use of Claude. To offer Enterprise Frontier Safeguards (EFS) on Claude Platform, that split has to be at the organization level, and two workspaces inside a single organization don't satisfy it. The setup steps on the EFS card in the Verification Portal can create the internal organization or link an existing one. A link can't be undone, so verify which organization you're picking. Also read up on what can block EFS for your internal organization before you accept the terms.